GenerativeAgent, ASAPP's customer service solution powered by Claude, leads customers to move from terse, command-like interactions to full, natural conversations within just a few exchanges, according to Anthropic's case study. Nirmal Mukhi, ASAPP's VP of AI Engineering, described the usual expectation: "We expect a very rigid, menu-driven system." The platform also maintains context throughout a conversation, so customers don't have to repeat information.